**How to take a web app change from preview to pull request in Claude Code on desktop**

These steps use features that Anthropic added to Claude Code on desktop on February 20, 2026.

1. **Run the app in the preview.** Have Claude Code start the dev server, which displays the running app directly in the desktop interface. Claude views the webapp UI, reads console logs, catches errors and continues to iterate, which removes the need to open a browser and report back in words.

2. **Point at what should change.** Select a visual element in the preview and pass your feedback on it directly to Claude, which then iterates on it.

3. **Review before pushing.** Once the changes look right, click the "Review code" button. Claude examines your local diffs, meaning the code changes still on your machine, and leaves comments inline in the desktop diff view. The comments highlight bugs, make suggestions and flag potential issues. Anthropic presents this as a second set of eyes that catches obvious issues before anything leaves your machine.

4. **Act on the comments.** Ask Claude to address the inline comments and make the changes.

5. **Open a pull request and watch it in the app.** This step applies to code hosted on GitHub. After you open the pull request (PR), Claude Code tracks its status, including passes and failures of CI (continuous integration) checks, and you can follow that status without leaving the desktop app. Claude Code uses the GitHub CLI under the hood to do this.